A business analyst reviewed the rules extracted from an old pricing program and flagged one as a long-standing bug. He fears that tests of "same behavior" will lock the bug into the new code. The `modernize-transform` command of the Code Modernization plugin accounts for his review.

Before planning, Claude reads the module's source, the rules in `BUSINESS_RULES.md` that reference it, and any verdicts in `analysis/$system/RULE_REVIEWS.json`. A rule marked `wrong` is not pinned as the oracle, the reference for correct behavior. Claude uses the reviewer's note for what is right, and asks if the note does not say. A P0 rule marked `discuss` is handled differently: it is a question to settle at the plan gate, where the user approves the plan, before any code is written. A clear note from the analyst therefore determines what replaces the faulty rule.